`onSessionJoin`, `onSessionLeave` and `onError` are session callbacks of `IZoomVideoSDKDelegate`, the C++ event interface of the Zoom Video SDK for Windows. `onSessionLeave` is declared twice: one overload has no arguments and the other takes a `ZoomVideoSDKSessionLeaveReason`. The same group holds two password callbacks, `onSessionNeedPassword` and `onSessionPasswordWrong`, and each receives an `IZoomVideoSDKPasswordHandler*`. The signatures below are those given in the Windows API reference of the partner-built Zoom plugin in Anthropic's knowledge-work-plugins repository.

```cpp
virtual void onSessionJoin() = 0;
virtual void onSessionLeave() = 0;
virtual void onSessionLeave(ZoomVideoSDKSessionLeaveReason eReason) = 0;
virtual void onError(ZoomVideoSDKErrors errorCode, int detailErrorCode) = 0;
virtual void onSessionNeedPassword(IZoomVideoSDKPasswordHandler* handler) = 0;
virtual void onSessionPasswordWrong(IZoomVideoSDKPasswordHandler* handler) = 0;
```